Sandbox containers on Docker Desktop, and machines on your network under some Docker Engine releases earlier than 28.3.3, can obtain an administrator's token from one optional part of the self-hosted Claude Managed Agents Compose stack. That part issues the token to whoever connects, so keep nothing but disposable data in the stack while it is enabled. The component is the release's mock sign-in provider, which exists for trying the console's single sign-on.